Raj handles laptops for a robotics startup. The company's sign-in server for Claude Code is running, but when the first developer opens the terminal's login picker, there is no option for it.

That picker has no entry for Claude apps gateway, so Raj adds three keys to the machine's managed settings file, which he deploys via MDM or directly on disk. `forceLoginGatewayUrl` takes the gateway's `public_url` value:

```json
{
  "forceLoginMethod": "gateway",
  "forceLoginGatewayUrl": "https://claude-gateway.internal.example.com",
  "parentSettingsBehavior": "merge"
}
```

The developer, on Claude Code v2.1.195 or later, then runs `/login` in a session, presses Enter on the **Cloud gateway** screen, and completes the browser sign-in. A TLS fingerprint prompt appears on first connect.

Setting `forceLoginMethod` without a URL leaves the developer at a "Contact your IT administrator" message. The login keys can't come from the gateway's `managed.policies[].cli` block, which only reaches clients that are already connected.